**`validate_repository` and `validate_archive`**

These two endpoints of the beta Claude API check whether a plugin marketplace would synchronize into claude.ai. Neither one connects the marketplace or stores it.

```
POST /v1/organizations/plugin_marketplaces/validate_repository
POST /v1/organizations/plugin_marketplaces/validate_archive
```

Validate Plugin Marketplace Repository, the first, examines a marketplace held in a public GitHub repository. Validate Plugin Marketplace Archive, the second, examines a marketplace uploaded as a `.zip` of the marketplace directory. They differ in where the marketplace comes from, while the question they answer is the same.